Task 3 (Valuation Analysis) of the initiating-coverage skill, in the equity-research vertical plugin of Anthropic's financial-services GitHub repository, discounts projected cash flows in its discounted cash flow (DCF) analysis with this formula:

```
PV of Projected FCF = Σ [FCFt / (1 + WACC)^t] for t = 1 to 5
```

FCFt is the unlevered free cash flow in forecast year t, and WACC is the weighted average cost of capital. Each of the five years is multiplied by its own discount factor, 1/(1 + WACC)^t, and the five present values are added together.